**Q: We have an AES key under 256 bits in Azure Key Vault that we'd like to reuse for Claude. It fails verification. Is there a setting that makes it acceptable?**

You need a different key. With customer-managed encryption keys (CMEK) on Azure Key Vault, an AES key shorter than 256 bits fails verification, and so does a key of an unsupported type. Create a key of a supported type and add that one instead.

Three other causes can fail the new key:

- Its current version lacks the right organization tag.
- A new role assignment isn't in effect yet. That can take a few minutes, so wait and try again.
- The vault's network rules block Anthropic. Compare them with the vault settings Anthropic needs.